An infrastructure engineer at a game studio runs a pool of the studio's own machines and wants Claude's work from the build-tools Slack channel to run there. Claude Tag's `environment_id` setting names where Claude's sessions run, and it can be sent in `settings` on the beta Claude API request `POST /v1/organizations/claude_tag/slack_channels`. The value is a string of 1 to 64 characters and takes one of two kinds of identifier. One is an active environment of the organization, beginning with `env_`. The other is a self-hosted runner pool of the organization, beginning with `ccpool_`, provided every member may use it. He sends the pool's `ccpool_` identifier after confirming that it is open to all members. Sending null later clears the setting.